After a test call, a junior engineer searches his server for the video file that his Zoom bot should have made. The call to begin recording returned success, yet nothing playable exists on disk.

Nothing is broken. The meeting-bots guide in the Zoom plugin (anthropics/knowledge-work-plugins) says that the Meeting SDK's `StartRawRecording()` enables raw media flow and does not create a finished MP4 by itself. The developer still has to persist the raw data, PCM for audio and YUV for video, or post-process it with their own pipeline.

His bot needs to subscribe audio and video delegates after `StartRawRecording()`, then write the PCM/YUV they receive or send it downstream. If what he really wants is a Zoom-hosted MP4 after the meeting ends, the guide points to another path: cloud recording settings, webhooks and the recordings REST API.